**Our self-hosted Claude Managed Agents config has the gateway URL, format, and model map. I assumed the server would fall back to some default way of authenticating. Does it?**

No default exists. With `inference.provider: gateway`, you also have to set `inference.credentials.supplier` (environment variable `CMA_INFERENCE__CREDENTIALS__SUPPLIER`), which tells the server where the gateway's credential comes from. Pick the value that matches what your gateway accepts:

- `env` if the gateway takes one long-lived key.
- `oauth_exchange` if it takes short-lived tokens.
- `azure` if it takes Microsoft Entra ID tokens, which are issued to the server's own Azure identity.

Each choice brings its own required settings. For example, `env` needs `inference.credentials.env.var`, and `azure` needs `inference.credentials.azure.scope`. Restart your servers after editing the settings file.